**I've been copying code out of PhpStorm and pasting it into the Claude Code prompt every time. Is there an easier way, and can I keep a particular file out of it?**

Pasting isn't necessary once the Claude Code JetBrains plugin is installed and Claude Code is connected to the IDE. The plugin's selection context feature shares the current selection or tab with Claude Code automatically. You can highlight a function in PhpStorm and ask about it, or just have the relevant tab open.

Because the sharing is automatic, it helps to know the way to make an exception. A `Read` deny rule for a file excludes that file from what the IDE shares with Claude Code. This behavior is the same across the supported JetBrains IDEs, including IntelliJ IDEA, PyCharm and WebStorm.